A developer who wants the Claude API to summarize old conversation history automatically, without deciding when each summary gets written, can set a token threshold on normal Messages API requests. The API watches the input size, and when the threshold is reached it writes a summary of earlier context in the middle of that same request. This beta feature is called threshold compaction, or compaction at a token threshold.